**Saw a `fallbacks` parameter mentioned around Claude Fable 5. What's it for?**

The `fallbacks` parameter lets a request be retried on a different Claude model. Its use with Claude Fable 5 is handling classifier refusals, the cases where a classifier refuses the request. With `fallbacks`, the refused request can be tried again on another Claude model.

Suppose your application sends its traffic to `claude-fable-5` and some requests come back as classifier refusals. The `fallbacks` parameter is the feature to reach for when you want those requests attempted on a second Claude model. Anthropic's guide on refusals and fallback explains how to set it up.